**Q: I just installed Anthropic's small-business plugin. When the ad-manager skill wants to change something in my ad account, what will the request look like?**

The skill's Change Playbook tells Claude to use one fixed layout, called the approval block, for every proposed change. Dollars come first, and you should be able to decide without scrolling:

```
Change:      <what, named exactly as it appears in the ad account>
Costs today: <$ per month at current settings>
After:       <$ per month after the change>
Net:         <$ change per month, plus the expected effect on results>
Reversible:  <Yes or No, and how>
Proceed?
```

So each request names the item as your ad account names it, shows the monthly cost before and after, gives the net change along with its expected effect on results, says whether and how it can be undone, and ends by asking for your go-ahead.